# The layout of the Browser Use Demo test suite

The Browser Use Demo in Anthropic's claude-quickstarts repository lets Claude navigate websites, read page elements and fill forms through a Streamlit interface. The README of its `tests/` directory describes four files. One of them, `conftest.py`, holds shared fixtures and mocks. The other three hold the tests.

The largest is `test_message_renderer.py`, which the README puts at about 300 test cases for the MessageRenderer class. These tests check initialization under various state configurations, the rendering of every message type (string, dict and ToolResult), and the rendering of conversation history with complex structures. They also probe empty messages, None values and circular references, error handling for malformed data, missing fields and exceptions, Unicode and special characters, and performance with large messages.

Helper functions are the subject of `test_streamlit_helpers.py`, with about 150 test cases by the README's count. It exercises `setup_state()` with fresh and partial initialization, `get_or_create_event_loop()` with various loop states, and `authenticate()` with different providers and key states. Environment variables that are present, missing or invalid are covered here too, as are lambda evaluation in state initialization, concurrent access and thread safety, and error recovery.

End-to-end behaviour is left to `test_integration.py`, which has about 50 test cases. Its scope is the complete message rendering pipeline, state initialization and persistence, event loop management with async operations, error propagation across components, and the full user interaction workflow. It also tests performance with datasets of 1000+ messages and deeply nested content structures.